Finding a company's brand signals, writing them up as guidelines and applying them to new content are three separate jobs, and one Claude Cowork plugin gives each its own slash command. Typing `/brand-voice:discover-brand` runs Brand Discovery, `/brand-voice:generate-guidelines` runs Guideline Generation, and `/brand-voice:enforce-voice` runs Brand Voice Enforcement. Together these make up the feature set of Tribe AI's Brand Voice plugin.